**Q: Searched the Java SDK for `AnthropicVertex` and came up empty. What's it called outside that example?**

Each Anthropic SDK names its client for Claude Models on Google Cloud (Google managed) differently. In Java it is `VertexBackend`. The rest:

| Language | Client |
|---|---|
| C# | `AnthropicVertexClient` |
| Go | `vertex.WithGoogleAuth()` |
| PHP | `Anthropic\Vertex\Client` |
| Ruby | `Anthropic::VertexClient` |
| Rust | `vertex::Client` |

For user profiles, whichever one you pick should be the latest version. Give it the end customer's ID through its user profile argument, and it sends the `anthropic-user-profile-id` header.